The `/legal-hold` skill in Anthropic's `litigation-legal` plugin checks the Role under `## Who's using this` in the plugin's `CLAUDE.md` before a hold goes to custodians. If the Role is Non-lawyer, Claude asks whether an attorney has reviewed the hold and does not send the notice without an explicit yes. The skill's reason is that scope, custodian list and timing create the preservation record the company will be judged on if spoliation is argued later. Issuance requires this gate, while drafting and scoping do not.